Configuring and customizing Salesforce is the use that a Claude marketplace listing sets out for the group it calls builders. The same listing treats knowledge workers separately, giving them tasks like asking about pipeline or creating campaigns. The tool it names for the builders' configuration and customization work is the Salesforce MCP Server, which reaches Claude as the Salesforce Headless 360 plugin and is listed as Beta.